**Review checklist for a TRES-vs-DeBank wallet card**

The `tres-asset-balance-validation` skill of the TRES Finance plugin for Claude Code builds a report with one card per validated wallet, comparing TRES Finance balances with DeBank. These checks confirm that a card follows the skill's rules.

1. **Are there two sections, in the right order?** The top of the card must be the DeFi Positions box, with a `#7c3aed` purple border on a dark purple `#1a1033` background. The table of regular token comparisons comes after it.

2. **Is the card open when it holds positions?** A card containing DeFi positions should use `<details open>`, which makes those rows visible at once.

3. **Does each number have its dollar value beside it?** Fiat values go in parentheses after every token amount and every delta percentage. The correct forms look like `846,492.356 ($17,562.21)` and `5.33% ($81.21)`. The pattern `($X,XXX.XX)` always has two decimals and commas between thousands.

4. **Are there empty parentheses?** There should be none. A null or missing fiat value is left out altogether.

5. **Do equal amounts show a $0 fiat delta?** They will if both columns were priced with DeBank's token price, which the skill requires as the single price source. With that rule, the dollar figure beside the delta is the real USD value of the difference in amounts. Pricing the TRES column with TRES `fiatValue` and the DeBank column with DeBank's price is prohibited, because it yields misleading deltas when TRES and DeBank quote different prices for a token.